**Comparing the directories of claude-code-playground**

The Anthropic DevRel team sorts its GitHub repository anthropics/claude-code-playground by kind of entry. Five subdirectories of `claude-code/` concern Claude Code itself, and skills and demos sit at the top level.

| Directory | Holds | Folder rule |
| --- | --- | --- |
| `claude-code/hooks/` | Hook examples | One per hook |
| `claude-code/claude-md/` | Real `CLAUDE.md` files with commentary | |
| `claude-code/settings/` | `settings.json` examples | |
| `claude-code/workflows/` | End-to-end personal setups | One per person or workflow |
| `claude-code/mods/` | Mods | One per mod |
| `skills/` | Reusable skills not in the official marketplace | |

"Mods" is the repository's word for plugins that either change what Claude Code does or draw a UI of their own.

**Two demo directories.** The names are close, but the contents differ. In `demos/` are art-of-the-possible pieces, each pairing a result with the story of how it was made; they are not offered as templates to fork. The `launch-demos/` directory is for demos that were shown at model launches, and it supplies the exact prompt and setup so that readers can try them themselves.

**What the directories share.** The same caution from the README applies to all of them: nothing in the repository is best-practice canon. A `settings.json` example or a personal workflow should be read as "here is what we did", not "here is what you should do".